The "Rule 11 / Patent Local Rule" guardrail is the first of the patent-mode guardrails in the `/claim-chart` skill of Anthropic's claude-for-legal repository. It notes that infringement and invalidity contentions require a reasonable inquiry and a non-frivolous basis. The consequence is stated directly: "A chart out of this skill is a draft, not a contention." The guardrail applies in addition to the skill's shared guardrails.